Your plugins is a section of Claude's unified Plugins page, the page that combines plugins, skills, and connectors. It sits above the plugins that are available to browse, so it comes first. The section includes plugins from your organization as well as plugins that someone has shared with you. The page is available on Free, Pro, Max, and Ultra plans, begins rolling out to Team plans on November 30, 2026, and reaches Enterprise plans afterward.